The `name` and `description` fields in a skill's YAML frontmatter determine when Claude will use that skill, according to the skill-development skill in Anthropic's plugin-dev toolkit. For that reason the guidance asks authors of Claude Code plugin skills to be specific about what the skill does and when to use it. It also advises writing in the third person, giving "This skill should be used when..." as the preferred form instead of "Use this skill when...".